**Programmatic tool calling moves intermediate work out of the model**

Programmatic tool calling lets Claude hand data processing to code in a code execution container (Claude API, `code_execution_20260120` or later). Filtering, aggregation and similar transformations run in that code, so they use no model tokens. Grouping several tool calls in a single code execution also carries less overhead than spreading them over separate model turns. For scale, calling 10 tools directly takes roughly 10 times the tokens of calling the same tools programmatically and returning a summary.